**PreModelSwitch matcher forms**

A PreModelSwitch matcher in Claude Code v2.1.251 or later selects which requested model switches run the hook, and it can be written three ways. An exact name such as `claude-opus-4-6` targets one model. A `|`-separated list such as `claude-opus-4-6|claude-opus-5` targets each model named. A regular expression such as `.*opus.*` targets names that fit the pattern.